**For the approval tiers in Anthropic's Claude Code review webinar, I assume the tier depends on who wrote the pull request?**

No. The announced topic in Anthropic's webinar "How the Claude Code team does code review," scheduled for November 18, 2026, is "How to scale human approval by risk, with tiers set by the change rather than the author." So the amount of human approval follows the risk, and what places a pull request in a tier is the change it makes. The author does not set the tier. This fits Anthropic's broader description of its process, in which human attention is focused where the risk is.